A junior associate is preparing a research list for a partner. The accused company seems to encourage its customers to use a patented method, and some steps of that method appear to be carried out by a different business. He wants to know which court decisions to read first.

Step 5 of the patent workflow in the `/claim-chart` skill, part of the litigation-legal plugin in Anthropic's claude-for-legal repository, names authorities for both situations. For induced infringement under §271(b), it cites *Commil USA, LLC v. Cisco Systems, Inc.*, 575 U.S. 632 (2015) and *Global-Tech Appliances, Inc. v. SEB S.A.*, 563 U.S. 754 (2011). For divided or joint infringement under §271(a), it points to the directs/controls test of *Akamai Techs., Inc. v. Limelight Networks, Inc.*, 797 F.3d 1020 (Fed. Cir. 2015) (en banc). The step applies in infringement mode only, and Claude is told to flag these issues, not opine on them.